# How to Send Manual Captions as Host with the Windows Zoom Meeting SDK

The Zoom plugin in the GitHub repository anthropics/knowledge-work-plugins includes a captions and transcription guide for the Windows Zoom Meeting SDK. These steps follow its route for typed captions. `g_captionController` is the `IClosedCaptionController*` returned by `GetMeetingClosedCaptionController()`.

**1. Choose the feature.** Manual captions are typed by a person, while live transcription is automatic speech-to-text. The guide treats them as separate features and says to enable the one you need. It also warns that most enable and disable operations require host privileges.

**2. Enable manual captions and assign the privilege.** The guide's integration example does both in a handler for the host. Its helper `enableManualCaptions()` calls `EnableCaptions(true)` and `EnableMeetingManualCaption(true)`. Its helper `assignCaptionPrivilege()` wraps `AssignCCPrivilege(userId, assign)`, where a user ID of 0 means the current user.

```cpp
void onIsHost() {
    enableManualCaptions();
    assignCaptionPrivilege(0, true);  // Assign to self
}
```

**3. Send the text.** `SendClosedCaption()` works only for a user who has been assigned the closed caption (CC) privilege. The example reports `SDKERR_NO_PERMISSION` as having no permission to send captions.

```cpp
void sendManualCaption(const wchar_t* captionText) {
    if (!g_captionController) return;
    
    // Only works if you have been assigned CC privilege
    SDKError err = g_captionController->SendClosedCaption(captionText);
    if (err == SDKERR_SUCCESS) {
        std::cout << "Caption sent" << std::endl;
    } else if (err == SDKERR_NO_PERMISSION) {
        std::cerr << "No permission to send captions" << std::endl;
    }
}
```

**4. Convert before display.** Caption text is `zchar_t*`, a wide string, and the guide says to convert it to UTF-8 for display.